Hana inherited a Python service whose dependencies were pinned long ago. Her ticket says to let the service's Claude Managed Agents agent consult a stronger model during a turn, and before touching code she wants to know what must be upgraded and whether a special opt-in flag is involved.

The feature is the advisor, a roster entry of the form `{"type": "advisor", "model": ...}` inside the agent's `multiagent` block. It works under the standard `managed-agents-2026-04-01` beta header. The version to check is the SDK's, because the typed roster shape requires the Python package `anthropic>=0.121.0`. Hana raises the pin:

```
pip install -qU "anthropic>=0.121.0"
```

Then she sets up the client and the header list:

```python
import anthropic

BETAS = ["managed-agents-2026-04-01"]
client = anthropic.Anthropic()
```

She passes `betas=BETAS` on calls such as `client.beta.agents.create` and `client.beta.sessions.create`.